The Claude Code desktop app, as redesigned in April 2026, has parity with CLI plugins, meaning the plugins used with Claude Code on the command line. Two cases are covered: plugins that an organization manages centrally and plugins that a user has installed locally. In both, the plugins work in the desktop app exactly the way they do in the terminal.